Daniel, an accountant, approved a month-end workflow in his AI app last week. Today the app asks his permission again, this time for a reconciliation routine stored inside that workflow's folder. He suspects that the app forgot his earlier answer.

The prompt is what SEP-2640, the Model Context Protocol (MCP) Skills Extension (created 2026-04-23, status Final), requires. Both items are skills, meaning directories of agent instructions with a `SKILL.md`, and one is nested in the other. Approval is per skill: approving one says nothing about skills nested within it. Activating a nested skill, whether by loading it as a skill in its own right or by giving effect to its frontmatter, requires fresh, explicit user consent. Approval of the enclosing skill does not substitute.

If Daniel agrees, the routine's frontmatter takes effect under the same rules as any MCP-served skill, including the approval gate on `allowed-tools`.